Resource control policies (RCPs) that shut out outside accounts call for early action: request an exception covering Anthropic's AWS account. Anthropic reads and writes your bucket when you use Enterprise Frontier Safeguards, a beta feature, on Claude Platform on AWS. That bucket is an Amazon S3 bucket in a supported region, and `us-east-1` is the location Anthropic recommends for it.